**Q: Do I have to commit to either cloud or local in Claude Code? Most of my work is fine in the cloud, but now and then something needs to run on my own computer.**

A Claude Code project combines the two. Its threads run in the cloud, like cloud sessions. When you ask for a thread on your computer, the project uses Remote Control to run it there. Remote Control is the feature that connects claude.ai/code or the Claude mobile app to a Claude Code session executing on your machine, where your filesystem, MCP servers, tools, and project configuration stay available. Remote Control is offered on Pro, Max, Ultra, Team, and Enterprise plans, and your computer has to stay on while it runs.